**I've combed the event stream for the tool call where my agent kicked off its workflow, hoping to read the program it wrote. Am I filtering wrong?**

Your filter isn't the problem. With dynamic workflows in Claude Managed Agents (beta), the agent writes a program, called a workflow, that runs many agents and combines what they return. Three things are not shown to your client:

- the tool calls the agent makes to start and manage runs
- the result each thread returns to the workflow
- the workflow's code

The code has a workaround: you can ask the agent for the workflow. For progress, the session's events include `workflow_run.created`, `workflow_run.phase_started`, `workflow_run.phase_ended` and `workflow_run.status_ended`.